A developer who needs the official text of the Skills extension for the Model Context Protocol (MCP), for example to build a server or client that handles agent skills, has two places to read. The MCP website carries an overview. The specification itself is on GitHub at `specification/beta/skills.mdx`, inside the repository named modelcontextprotocol/ext-skills.